After weeks of running his inventory tools as a local process, Olu wants to try the same code behind a URL on his own machine, switched by configuration alone.

The MCP TypeScript SDK v2 example server in Anthropic's mcp-builder skill (anthropics/skills repository) ends with that switch, where `createServer` is the factory that builds the server:

```typescript
if (process.env.TRANSPORT === "http") {
  const handler = createMcpHandler(createServer);
  const app = createMcpExpressApp();
  const nodeHandler = toNodeHandler(handler);
  app.all("/mcp", (req, res) => void nodeHandler(req, res, req.body));

  const port = Number(process.env.PORT ?? 3000);
  app.listen(port, "127.0.0.1", () => {
    console.error(`example-mcp-server listening on http://127.0.0.1:${port}/mcp`);
  });
} else {
  serveStdio(createServer);
  console.error("example-mcp-server running on stdio");
}
```

`createMcpExpressApp()` supplies `express.json()` plus Host/Origin checks for localhost, and `toNodeHandler` adapts the handler to Express. The app mounts at `/mcp` and listens on 127.0.0.1, using the `PORT` environment variable or 3000. Without `TRANSPORT=http`, the server calls `serveStdio(createServer)` and logs its startup message with `console.error`, because stdout carries the protocol.